A systems administrator at a large consultancy pulls artifact activity for every member each morning. The results arrive 100 rows at a time, and he would like fewer round trips.

The `limit` parameter of Get Artifact Activity, the beta Claude API endpoint `GET /v1/organizations/analytics/artifacts`, sets the maximum rows returned. It accepts 1 to 1000 and defaults to 100. It acts as the page size only when `group_by[]` multiplies the cube, the breakdown by `artifact_type` and `is_shared`. His query groups by `user_id`, so `limit=1000` gives him the largest pages, with further rows reached through `next_page`. On an ungrouped query, `limit` is not a page size, because that cube is finite and returned in full.

```bash
curl -G https://api.anthropic.com/v1/organizations/analytics/artifacts \
    -H "Authorization: Bearer $ANTHROPIC_API_KEY" \
    -d 'date=2026-09-01' \
    -d 'group_by[]=user_id' \
    -d 'limit=1000'
```